A travel itinerary agent on Claude Fable 5.2 gets occasional nudges to tell the traveler what it is doing. To keep the history tidy, the developer strips old nudges before each new Messages API request, and requests start getting rejected.

Those nudges are turn-scoped system messages (`clear_at: "next_user_message"`, beta, `mid-conversation-system-clear-at-2026-08-21` header), available where the platform supports mid-conversation system messages. Each one has to stay in `messages` on later requests. Removing a reminder, or changing its wording, counts as editing an earlier turn. On Claude Fable 5.2 such an edit invalidates the thinking blocks that follow it, and by default the Messages API then rejects the request.

The fix is to delete the cleanup step and resend every earlier reminder exactly as it was first written, in its original position.